**Questions and answers on the Claude Cowork "Popular use cases" guide**

*What does "Popular use cases" cover?*
It is part of Anthropic's Claude Cowork product guide and describes, by its own count, seven of the most common ways knowledge workers use Claude Cowork, including research synthesis, meeting prep, inbox triage and catching up after time away. Each entry gives a situation, a request to make, the expected result and tips.

*Do the examples apply only to the jobs they mention?*
No. The guide calls the named roles illustrative and says the patterns generalize across a wide range of work.

*Can Claude Cowork prepare someone for a meeting when the context is scattered?*
The guide's example is a partnerships lead with a quarterly customer review in 90 minutes. Claude Cowork pulls together the latest Gmail thread, two Slack exchanges, a shared Google Doc and calendar notes from the previous meeting into a one-page prep doc, with links back to the originals. The guide says Claude Cowork will report any source it couldn't access, such as Gmail when it isn't connected yet.

*What makes a meeting prep request work better?*
The guide advises naming the people, the topic and the timebox, and being specific about the decision the meeting is about. Asking for a "top three" instead of a dump, it says, forces better prioritization. The example prompt requests "the three things I should go in knowing and the two open questions to raise."

*Can a weekly report start without a prompt each week?*
The guide recommends scheduled tasks for this, so that Claude Cowork begins the draft automatically, for example every Friday morning. It pairs this with building the report template once and reusing it every week.